**Using a gcloud access token to update a memory**

A token from gcloud authenticates a memory update when it is sent as `Authorization: Bearer $(gcloud auth application-default print-access-token)`. The request URL includes the Google Cloud project, the `global` location and a workspace ID, followed by the memory store and memory IDs:

```
https://claude.googleapis.com/v1/projects/$ANTHROPIC_GOOGLE_CLOUD_PROJECT/locations/global/workspaces/$ANTHROPIC_GOOGLE_CLOUD_WORKSPACE_ID/invoke/v1/memory_stores/$MEMORY_STORE_ID/memories/$MEMORY_ID
```

In the documented call, `anthropic-version: 2026-10-21` and `anthropic-beta: agent-memory-2026-07-22` accompany it. This form of the Claude API's beta Update a Memory endpoint applies to Google Cloud (Anthropic managed).